**Mixed stack here, Python plus Node. Can one Claude Managed Agents environment preinstall from both ecosystems while the network stays restricted?**

Yes. The `packages` field of a Claude Managed Agents (beta) cloud environment holds one list per package manager, so `pip` and `npm` entries can sit side by side. There is one condition: with `limited` networking, you must also set `allow_package_managers` to `true`, or the API rejects the request with a 400 error. This Python SDK request meets it:

```python
environment = client.beta.environments.create(
    name="data-analysis",
    config={
        "type": "cloud",
        "packages": {
            "pip": ["pandas", "numpy", "scikit-learn"],
            "npm": ["express"],
        },
        "networking": {"type": "limited", "allow_package_managers": True},
    },
)
```

Listing the registry hosts in `allowed_hosts` does not replace the flag; the request still fails with a 400 without it.